`create_campaign_with_sequence`, `get_campaign_details` and `get_campaign_sequences` are the campaign-related tools named in the lemlist plugin's listing in the Claude marketplace. They are three of the ten tools on that page, and each has the word "campaign" in its name. The same listing says the plugin lets users manage lemlist campaigns through natural conversation.